Doubt about whether a clinical observation counts as an adverse event should be resolved by reporting it. Likewise, whether an event gets reported in the study does not depend on the clinician's view of its relationship to the drug, biologic or device under investigation; that assessment is recorded as part of documentation. Both rules are stated in subsection 8.3.3.2 of the NIH/FDA clinical trial protocol template, an asset of the clinical-trial-protocol skill in Anthropic's anthropics/healthcare GitHub repository.